# Questions about refused OpenShell policy proposals

An agent in an NVIDIA OpenShell sandbox asks for network access by submitting a proposal to the policy API at `http://policy.local`. OpenShell's Policy Advisor guide (v0.1.2) describes two separate points at which the request can be turned down.

**Can a proposal fail before anyone reviews it?**
Yes. `POST /v1/proposals` answers with a 202 containing two arrays. `accepted_chunk_ids` has one ID for each operation the gateway accepted, and `rejection_reasons` has one entry for each operation it refused at submit time. Every operation sent is counted in one array or the other. The refused ones never reached human review, and the agent is told to fix and resubmit them before it waits on the accepted ones.

**Where does a later rejection show up?**
In the state of the individual proposal. `GET /v1/proposals/{chunk_id}` returns `status`, whose values are `pending`, `approved` and `rejected`. The singular field `rejection_reason` holds the reviewer's free-form note and is set only on a reject. A third field, `validation_result`, is the gateway prover's verdict on that chunk and can be empty.

**What does the agent do when `/wait` reports `rejected`?**
After `GET /v1/proposals/{chunk_id}/wait` returns that status, the agent reads both fields. The prover's verdict often explains a reject driven by automated checks. Content in either field is addressed in a revised proposal. With nothing in either, the agent writes something materially different or asks the user.

**Is a timeout a rejection?**
No. A reply of `pending` with `timed_out: true` calls for another `/wait`.

**What about HTTP errors?**
A non-2xx response is surfaced to the user, and the denied action is not retried without approval.